**Q: Why would `"inline_agents": {"type": "disabled"}` appear twice in one Claude Managed Agents config? Looks like a copy-paste slip, and I'm tempted to delete one.**

Keep both. Inline agents are ones the coordinator defines itself, running on its model with all its tools. The entry under `subagents` covers direct delegation, and the one under `workflows` covers dynamic workflow runs. If the roster exists to pin cheaper workers or narrow tool sets and workflows are on, disable inline agents in both places and list those workers in `workflows.predefined_agents` too. In Python (beta):

```python
multiagent={
    "type": "multiagent_20261001",
    "subagents": {"type": "enabled", "predefined_agents": [extractor.id],
                  "inline_agents": {"type": "disabled"}},
    "workflows": {"type": "enabled", "predefined_agents": [extractor.id],
                  "inline_agents": {"type": "disabled"}},
}
```

This block type isn't accepted on Amazon Bedrock, where only `coordinator` is.